**Q: Claude Tag, self-hosted environment. Can Claude use federated connections from it?**

No. Federated agent access in Claude Tag needs an Anthropic-hosted environment, and Claude can't use federated connections in a self-hosted environment. The restriction covers federated connections as a whole, whether the connection is a gateway, an AWS role, a Google Cloud identity, or an authorization server. For work that depends on one of these connections, have Claude run in an Anthropic-hosted environment, and do it in a Slack channel, which is where Claude acts under your organization's agent identity and where federated connections are available.